When an MCP client has to decide which scopes a particular operation needs, the MCP server's own answer to that request settles the question. Those scopes are required for the current request to be satisfied, so the 2026-07-28 Model Context Protocol specification, covering HTTP-based transports, gives clients a MUST-level duty to regard them as authoritative for that operation. The server delivers them in the `scope` parameter of its `WWW-Authenticate` challenge header.